A clinic supervisor may want students to draft client letters themselves while the software produces file memos. The legal-clinic plugin (anthropics/claude-for-legal) allows this by letting the pedagogy posture (assist, guide or teach, which sets the division of work between skill and student) vary by document type. In the guide that `build-guide` writes, that example would use these overrides beneath a default:

```
pedagogy_posture_default: guide
pedagogy_posture_client_letter: teach
pedagogy_posture_memo: assist
```

A third override, `pedagogy_posture_draft`, is also available. So that future skills can pick it up, a posture for a document type the skills currently lack goes, with a note, into `pedagogy_posture_other:`.